A backend engineer at a publishing house has been nominated for Anthropic's training and wants to know what the opening days involve and whether there is a test.

She is entering the Frontier Deployed Engineer Residency in Claude Frontier Academy, which begins with a 4-day stage called the intensive. Participants, known as residents, spend three days in person building a Claude system for a simulated enterprise. The build runs from the first customer request through security review to handover. On the fourth day, residents are graded on a new scenario. Those who pass earn their first badge, Claude Resident Engineer. The format reflects the program's medical model, in which engineers practice on realistic cases and are assessed on their work. The 12-week residency at her own organization comes after the intensive.